An hour after approving a new client of a video-script studio, an engineer notices that the account reads as approved while its retention exemption still hasn't switched on. Her instinct is to clear the eligibility flag and begin again.

Clearing it would cause damage. On Claude Platform, zero data retention (ZDR) and Enterprise Frontier Safeguards (EFS) use the same mark, and removing the mark ends the customer's EFS approval. When a marked ZDR customer's `programs.efs.status` is `active` but the `data_retention_exemption` feature stays `inactive` for more than a few minutes, the platform should stop ZDR and keep the mark in place. An hour is past that window, so the engineer moves the client's requests for models under the studio's ZDR terms to 30-day retention and leaves the user profile marked.